**Q: Our team ships to both phone platforms. Beyond the JavaScript side, what native groundwork does each one need for the Zoom Meeting SDK in React Native?**

Each platform has its own prerequisite for `@zoom/meetingsdk-react-native`, the React Native wrapper for the Zoom Meeting SDK. The React Native setup guide in the Meeting SDK skill of the partner-built Zoom plugin, hosted in anthropics/knowledge-work-plugins on GitHub, lists them this way.

On Android, include the Zoom Meeting SDK dependency in gradle, and include the required permissions. On iOS, make sure the Podfile and the framework setup are aligned with what the package expects.

The guide points to separate Android Setup and iOS Setup pages alongside these prerequisites.